Marisol runs a small landscaping business, and her laptop's desktop has become a wall of icons: screenshots of plant orders, project folders named things like "newnew2," and downloads she never moved anywhere. Sorting by file type didn't help her, because the names say nothing about what each item is.

A task in Claude Desktop fits this job because Claude organizes by contents. Once Marisol starts a new task in the Claude Desktop app and grants access to her desktop, Claude reads through the screenshots, the cryptically named folders and the stray downloads, then sorts them into a clean folder structure. When she comes back, she has a tidy desktop and a summary of what went where. The desktop app needs to stay open while Claude works, since that is how Claude reaches her files.